For tasks where a real browser has to act on a site, the TinyFish plugin in the Claude marketplace supplies an agent that is driven by a goal and operates in a live browser running in the cloud. This agent serves as TinyFish's default for browser and web automation, and within the plugin it goes by the name tinyfish-automation.